Retrying a refused request on another model can be arranged in two ways from Rust, and the platform decides which one applies. Where the platform offers the Claude API's server-side `fallbacks` feature, use it. Where it is missing, write the retry yourself and send the request again to your fallback model. Searching Anthropic's beta Rust SDK, the `anthropic` crate, for a third route will turn up nothing, since it contains no refusal fallback middleware.